A client that wants to display an event's content before the event is complete must ask for previews when it connects to a Claude Managed Agents (beta) stream, whether the stream covers the session or a single thread. The previews come as `event_start` and `event_delta`, live only on the stream, and are absent from the session's event history. The request is made with `event_deltas`, written `event_deltas[]` in curl, `--event-delta` in the CLI, `eventDeltas` in Java and PHP, and `EventDeltas` in C# and Go.